# Code review: shell setup for a Compliance API workflow

A pull request adds this Bash setup for a workflow on the Claude Compliance API. The workflow reads user chats and files and deletes some of them. According to the description, a single Compliance Access Key carries both `read:compliance_user_data` and `delete:compliance_user_data`.

```bash
export ANTHROPIC_COMPLIANCE_ACCESS_KEY=sk-ant-api01-...
export ANTHROPIC_COMPLIANCE_ACCESS_KEY=sk-ant-admin01-...
```

**Line 2 overwrites line 1.** The second value is a Console Admin API key, as its `sk-ant-admin01-` prefix shows. After both lines run, every request reading this variable sends the Admin key. In the Compliance API that key reaches at most the Activity Feed, Safety Cases and Safety Notices, so calls for chats and files will return 403 Forbidden. Give each key type its own variable:

```bash
export ANTHROPIC_COMPLIANCE_ACCESS_KEY=sk-ant-api01-...
export ANTHROPIC_ADMIN_KEY=sk-ant-admin01-...
```

Anthropic's cURL examples read `$ANTHROPIC_COMPLIANCE_ACCESS_KEY`. Swap in `$ANTHROPIC_ADMIN_KEY` when calling the Activity Feed with the Admin key.

**One key should not both read and delete.** `delete:compliance_user_data` permits deleting user chats, files, projects and code artifacts. Please use two Compliance Access Keys, one holding the read scope and the other the delete scope, so that a leak of the read key gives nobody the power to delete.

**The secrets do not belong in the repository.** Keep both key types in a secrets manager and out of source control. When you create the two new Compliance Access Keys, store each `sk-ant-api01-` value immediately, because claude.ai displays the full secret a single time.